The `changed` action had a wider meaning on or before October 23, 2026 (UTC) in the Activity Feed of Anthropic's Compliance API. Up to that day, an `org_security_control_attestation_updated` activity with this action could record a Security posture attestation that was saved again with the same value. Two checks together identify such an activity: its `created_at` is on or before that day, and its `status` equals its `previous_status`.